A developer runs an internal bot that helps engineers trace failing builds. Simple lookups work well, but on bugs that span several files the bot needs to reason through causes before it commits to one. The developer has been adding "write out your notes first" to prompts and then stripping the notes from the reply with a regular expression.

Thinking on Claude Platform covers this need. It lets Claude work through a problem before answering, much as a person uses scratch paper. Claude determines for itself how much thinking each request needs, and it keeps that work apart from the answer, so there are no notes to cut out of the reply. Tasks with several steps gain the most, including debugging, analysis, and agent work. In the Messages API, the setting is `thinking={"type": "adaptive"}`.